**We're three days into the vote on our MCP SEP and already have enough yeses. Can we close early? I'd also like to rework one piece, and the review window ends soon.**

Closing early isn't allowed. SEP-3398 (accepted 2026-10-14) keeps Model Context Protocol SEP votes open for the full seven days, and the one exception is a shortened emergency vote under hard freeze, the final month before release.

If your rework is a material change, making it during voting returns the proposal for review. Votes cast on the earlier revision can't accept the new one.

Watch the calendar as well. A vote that cannot conclude before the Core Maintainer review window closes is deferred to the next window, and a partial result does not count as acceptance.